Moving a key-authenticated Claude workload from Amazon Bedrock to the Anthropic-operated offering on AWS means changing the kind of key. An Amazon Bedrock API key is the key option for `bedrock-mantle` and `bedrock-runtime`. The key option on the other side is a Claude Platform on AWS API key. A workload can also authenticate with AWS IAM (SigV4), a method that Claude Platform on AWS and both Bedrock offerings support.